**Q: My agent asked for the list of MCP resources. What shape does the result have in TypeScript?**

In the Claude TypeScript Agent SDK, that tool is named `ListMcpResourcesTool`, and it returns an array of the available MCP (Model Context Protocol) resources:

```typescript
type ListMcpResourcesOutput = Array<{
  uri: string;
  name: string;
  mimeType?: string;
  description?: string;
  server: string;
}>;
```

Three strings appear on every entry: `uri`, `name` and `server`. The `mimeType` and `description` fields are optional, so check for them before displaying them. The output is the array itself, with no wrapper object around it, so you can iterate over it directly. The tool name ends in `Tool` while the type name, `ListMcpResourcesOutput`, does not, which matters if you match on tool names.